**I've built text-to-data tools before, and hallucinated numbers were always the worry. How does L'Oréal deal with that in its Claude system?**

L'Oréal's answer is largely architectural. In its conversational analytics system, specific types of queries are routed to purpose-built agents, such as a dedicated calculator agent for calculations, while Claude manages the overall workflow and synthesizes the results. The Claude Platform case study on L'Oréal says this design helps mitigate potential accuracy issues and keeps accuracy high across diverse analytical tasks. Thomas Menard, Head of Agentic Platform and LAB at L'Oréal, said: "Risk of hallucination has been tracked by the team and mitigated." His wording is mitigated, which is a narrower claim than eliminated.